**Q: What does `edits this checkout` at the end of the `/fork` confirmation mean?**

It means the background copy of your Claude Code conversation works in the checkout you're in. The note appears in two situations:

* You launched the session inside a worktree of a bare-repository layout. There is no main working tree to return to, so the copy stays where it is.
* Worktree isolation is turned off and your session isn't inside a linked worktree. The copy then edits the files you have open.

Compare `runs in the origin tree`, which appears when the copy was moved out of your linked worktree. When you see `edits this checkout`, remember that the original session keeps running in that same checkout.